**Q: I've integrated LLMs before, and an occasional wrong answer was tolerable. Why did Kai treat picking a model as such a high-stakes decision?**

Scale was the first reason. At the volume the cybersecurity company Kai handles, a single model error does not stay contained. It propagates through the pipeline and can leave a real vulnerability unremediated or an asset misattributed. The second reason was commercial. Kai co-founder and CTO Damiano Bolzoni said, "The CISOs we spoke with were not going to act autonomously on findings from a system that could not function at the level of their best analysts." Kai ran side-by-side model tests and selected Claude as its analysis layer.